**Claude Ship and the plans it is for**

Claude Ship is a set of agents that help a team get its GitHub pull requests ready to merge. It has three agents. Code Review looks for problems such as logic errors and security vulnerabilities, PR Steward works on review feedback and failing checks, and Claude Approvals checks a pull request against an approval policy the team writes. Claude Ship is for organizations on the Team plan or the Enterprise plan.